**Self-test: ticket routing with Claude, with answers**

**1. A developer will try ticket classification on a laptop and later run it as a service. What must be in place to call Claude?**
The Anthropic SDK has to be installed, and the developer needs a credential for the Claude API. CLI sign-in is an example that fits one's own machine, and Workload Identity Federation is an example that fits a service.

**2. List the signs that a large language model such as Claude is preferable to traditional machine learning for a classification task.**
There are seven: scarce labeled training data, categories likely to evolve, complex and unstructured text inputs, rules grounded in semantic understanding, a need to explain decisions, a wish to handle edge cases and ambiguous tickets better, and multilingual support without separate models.

**3. In Anthropic's example user intent categories (labels for what a customer wants), where do suspicious activity reports belong, and where do urgent security issues belong?**
Suspicious activity reports are part of *security concerns*, with data privacy inquiries and security feature assistance. Urgent security issues are part of *emergency support*, with critical system failures and time-sensitive problems.

**4. A customer asks what a clause in the terms of service means. Which example category applies?**
*Compliance and legal* applies. Besides terms of service inquiries, it covers regulatory compliance questions and legal documentation requests.

**5. Sort these three tickets: a slow application, a question about using an API, and a request for webinar dates.**
The first is a performance problem under *technical issue*, which also includes hardware problem, software bug and compatibility issue. The second is an API usage question under *integration and API*, beside integration assistance and third-party compatibility inquiries. The third is webinar or workshop information under *training and education*, beside product training requests and documentation inquiries.